**When a mod's first input change survives the retry in Claude Code**

If a mod edits a tool call's input and auto mode denies the call, the retry behaves in a particular way in some Claude Code interactive terminal and VS Code sessions. The mod's first edit stays on the repeated call, the `tool.call` hook runs again, and an additional edit is discarded. Leave the mod as it is unless Claude's reply says that auto mode couldn't check the call. In these sessions the denial reason is worded as follows:

```text
a hook changed this call's input after auto mode reviewed it
```